Increased latency is the drawback of hierarchical ticket classification with Claude. The approach organizes intents in a tree and places classifiers at every level, and running multiple classifiers can make routing slower. For that reason Anthropic recommends implementing the hierarchy with its fastest model, Haiku. One Haiku model ID used for ticket classification on the Claude API is `claude-haiku-5-5`.